"Who wrote this?" is the column that Mei's product manager wants on a dashboard showing the saved versions in an agent's memory store on Amazon Bedrock. Mei has to decide how to model the author in her code, and she wonders whether one fixed shape will do.

One shape is not enough. In the beta Managed Agents API on Amazon Bedrock, the writer of a memory version is recorded by `BetaManagedAgentsBedrockMemoryActor`, which is a union type, meaning a value can be any one of several types. The reference defines it this way:

```
BetaManagedAgentsBedrockMemoryActor = BetaManagedAgentsBedrockSessionActor or BetaManagedAgentsPersonActor or BetaManagedAgentsRoleActor or 2 more
```

Three members are named there, `BetaManagedAgentsBedrockSessionActor`, `BetaManagedAgentsPersonActor` and `BetaManagedAgentsRoleActor`, and two more types bring the total to five. Mei's author column therefore has to handle several kinds of writer.